**Q: What does the org-admin provider block look like in Anthropic's Terraform provider? Do I put `workspace_id` in it too?**

Leave `workspace_id` out, because the organization-level block can't set it. On the Claude API, first create the profile with `ant auth login --profile admin --scope org:admin`. Then give the block an alias and name that profile in `profile`:

```hcl
provider "anthropic" {
  alias           = "admin"
  organization_id = var.organization_id
  profile         = "admin"
}

resource "anthropic_workspace" "research" {
  provider = anthropic.admin
  name     = "research"
}
```

Every organization resource or data source has to select the block with `provider = anthropic.admin`, as the workspace above does. Anything that omits the line uses the default, unaliased block, which should hold only a workspace credential in a configuration that also manages Managed Agents resources.